**Troubleshooting the Go SDK tool runner for the Claude API**

These entries apply to `BetaToolRunner`, the beta helper in the Go SDK that runs the tool use loop automatically.

**A tool call appeared in a response, but its handler never ran.** Check whether `max_tokens` cut the call off. The runner deliberately leaves such a call unexecuted.

**It is unclear who handles `pause_turn`.** This stop reason appears when a server-side tool hits its iteration limit. The runner resumes the turn on its own, so code built on it needs no resume logic.

**Tools need to change mid-run, and the setup seems incomplete.** The methods are `AddTools(tool)` and `RemoveTools(tool)`. Confirm that `Betas` contains `anthropic.AnthropicBetaInlineTools2026_09_15`, which they require.

**The conversation history has grown long.** Call `CompactBeforeNextTurn(anthropic.BetaCompactionConfigUnionParam{})` to swap the history for a summary. The matching entry in `Betas` is `anthropic.AnthropicBetaCompact2026_09_04`. It is a different value from the inline tools one, so check for it by name.

**The application needs streamed output.** Use the streaming variant: construct the runner with `NewToolRunnerStreaming()` and loop over `AllStreaming()`.

**Only the final message is visible.** `RunToCompletion()` is the simple one-shot mode. Two other modes expose more: the `All()` iterator processes every message in the conversation, and `NextMessage()` iterates one step at a time.